The `page` query parameter of the Claude API's List Workspaces For Service Account endpoint (`GET /v1/organizations/service_accounts/{service_account_id}/workspaces`) takes an opaque cursor from an earlier response's `next_page`. If that cursor does not match an active membership, the endpoint returns a 400 invalid-request error. Three events make a cursor stop matching: the membership is removed, the workspace is deleted, or the service account is archived. To recover, restart pagination from the first page.